Before writing any prompts, a school-bus routing company's product manager asks what Claude will actually have in front of it. The job is to look up road closures online, update a route spreadsheet and file it in the right folder.

The sandboxed environment for Claude's computer use tool (`computer_toolset_20260801`) provides a lightweight desktop on Linux. Mutter serves as the window manager and Tint2 as the panel, and together they give Claude a consistent graphical interface to interact with.

The desktop also comes with preinstalled Linux applications for Claude's tasks, and the examples match this job closely:

- Firefox for the road-closure pages
- LibreOffice for the route spreadsheet
- text editors for notes
- file managers for filing the result

Claude sees these programs as screenshots and operates them through mouse and keyboard actions, which the company's application carries out.